**Analysis: two verification cascades at Datadog**

Datadog has built two systems in which a cascade of checks judges machine-generated output, both described in a claude.com article of July 21, 2026.

The earlier one is BitsEvolve, built in September 2025 as a closed-loop evolutionary optimization harness. What it judges is code: a council of models generates variants, and benchmarks, tests and production observability decide which survive. Sesh Nalla, Datadog's VP of engineering, calls it his first glimpse that parts of software "could be cultivated like living organisms." The catch was the feedback loop, which became the bottleneck, since evolution is only as good as the environment it adapts within.

Temper, the later system, judges specifications. Agents produce them instead of application code, and Temper's kernel reads each, verifies it and deploys the running system it describes. The article says this leaves no drift between what was verified and what is running, because the proved artifact and the executed artifact are the same.

Four independent layers stand between a spec and loading. Two examine its logic and states: symbolic reasoning proves guards satisfiable and invariants inductive, and exhaustive state exploration visits every reachable state. Two exercise it by running it. Deterministic simulation takes the actual production code path and injects seeded faults (drops, delays, reordering, crashes), so reusing a seed reproduces a failure exactly. Randomized property testing runs about a thousand pseudorandom action sequences, and any violation is shrunk to a minimal counterexample. For a small spec, all four finish in well under a second.